**Would 30 minutes work as an expiry for a file uploaded to Claude's Files API from Go? And could I bump it up later if a job runs long?**

Neither works. In the Claude API Go SDK, the lifetime goes in the `ExpiresInSeconds` field of `anthropic.FileUploadParams`, and it has to be a whole number of seconds from 3,600 (1 hour) to 7,776,000 (90 days). Thirty minutes is 1,800 seconds, which falls below that floor. The clock starts at the upload, and the value is fixed from then on, so choose one that covers your slowest job. Treat the setting as a limit on how long the file is usable in messages: expiry is not a guaranteed-deletion control.